**Keeping variance commentary traceable and within bounds**

A team that wants every figure traceable can tell Claude to take numbers only from project files or the connected ledger and to cite an export row or account for each one. It can also define what counts as material (for example, over 10% or $10,000), state that a positive variance on an expense line is unfavorable, and require the commentary template's order. Limits belong alongside these rules: report missing data instead of estimating, post nothing to the ledger, and give no tax or audit advice. All of this goes in the instructions of a Variance review project.